**`message.Type.Value()` stopped compiling in C#**

*This was how I detected agent message events in v12. What's the v13 version?*

Call `GetString()` and compare the result with the literal value. In the Claude C# SDK v13 (API version `2026-10-21`), the single-member enum `BetaManagedAgentsAgentMessageEventType` is gone and `Type` is a `JsonElement`:

```csharp
// v12
if (message.Type.Value() == BetaManagedAgentsAgentMessageEventType.AgentMessage) { }

// v13
if (message.Type.GetString() == "agent.message") { }
```

If your actual goal is to work out which variant a union holds, a string check isn't the tool. The union's `TryPick*`, `Switch`, and `Match` methods did not change in v13, so keep using them for that job.